**Q: If I only give an MCP server my Desktop folder, is it kept out of Documents and Downloads?**

That is the boundary roots are meant to set, with one condition. In the Model Context Protocol (MCP), roots grant a server access to specific files and folders on your machine. When Desktop is the only root, the server is not to access files in other locations such as Documents or Downloads. However, the MCP SDK does not enforce root restrictions automatically. The limit holds only if the server's developer has implemented a check that compares each requested path against the approved roots before the file operation runs.